Claude Opus 5.6 supports effort, the parameter that controls how many tokens a response uses, through the Messages API on five cloud platforms. They are Amazon Bedrock (bedrock-runtime), Claude Platform on AWS, Claude Models on Google Cloud (Anthropic managed), Claude Models on Google Cloud (Google managed) and Microsoft Foundry (hosted on Anthropic). Two Messages API lists omit the model: the one for Amazon Bedrock and the one for Microsoft Foundry (hosted on Azure).